**Whenever a user sends a message, I want my code to slip some extra background to the model. Can the Claude Agent SDK do that in Python?**

Yes, with a hook, which is a function that the SDK runs on a lifecycle event. The `UserPromptSubmit` event fires when a user message is about to go to the model. A hook for that event adds text by returning a `hookSpecificOutput` dict with two keys.

```python
from claude_agent_sdk.types import HookContext, HookInput, HookJSONOutput

async def my_hook(
    input_data: HookInput, tool_use_id: str | None, context: HookContext
) -> HookJSONOutput:
    return {
        "hookSpecificOutput": {
            "hookEventName": "UserPromptSubmit",
            "additionalContext": "Injected into the model's context",
        }
    }
```

`hookEventName` identifies the event, and the string in `additionalContext` is what gets injected into the model's context.